**Giving Claude Code a new slash command from a mod**

For a command like `/tally` to exist in Claude Code, a mod (a plugin with a JavaScript or TypeScript hooks module) can declare it when the session starts. Inside a handler for the `session.start` event, it supplies the command's name and a short description, then forwards the event with `return next(e)`. The call that makes the declaration is `$.command.register`, part of the `$.command` namespace. Mods work in v2.1.287 and later.

```javascript
export function register(on) {
  on('session.start', async ($, e, next) => {
    await $.command.register({ name: 'tally', description: 'Show how many tool calls Claude has made' })
    return next(e)
  })
}
```